# Worked example: mounting a folder of survey exports with a loop

A researcher has a local `surveys/` folder of CSV exports and wants one Claude Managed Agents (beta) session to analyze them all. Each file needs the same two steps: an upload through the Files API, then a resource entry whose `file_id` is the returned `file.id`. A Python loop does both, given an existing `agent` and `environment`.

```python
from pathlib import Path

paths = sorted(Path("surveys").glob("*.csv"))
if len(paths) > 500:
    raise ValueError("too many files for one session")

resources = []
for path in paths:
    file = client.files.upload(file=path)
    resources.append({
        "type": "file",
        "file_id": file.id,
        "mount_path": f"/surveys/{path.name}",
    })

session = client.beta.sessions.create(
    agent=agent.id,
    environment_id=environment.id,
    resources=resources,
)
```

The guard at the top reflects a platform limit: one session supports 500 files at most. Each file gets its own entry and its own path, and a nested path is as valid as `/src/main.py` would be, since parent directories are created automatically.

Paths are placed beneath the uploads directory. Just as `/data.csv` resolves to `/mnt/session/uploads/data.csv`, an export named `north_region.csv` is read at `/mnt/session/uploads/surveys/north_region.csv`.

The researcher could drop the `mount_path` line, because that field is optional. Meaningful filenames such as `north_region.csv` still matter, as the agent relies on a descriptive name to identify an upload.

Two portability notes apply. In C# and Go the array passed at session creation is `Resources`. On Amazon Bedrock, sessions obtain files without the Files API, so the upload loop does not carry over to that platform.